platform.claude.com/settings/security and claude.ai/admin-settings/organization#ip-allowlist are the two addresses for IP allowlist settings, a beta feature that limits covered requests to trusted IP ranges. The first is the Security page of the Claude Console and serves Claude Platform organizations. The second is the claude.ai page named **Organization and access**, listed under **Organization settings**, and it serves Claude Enterprise organizations.